# Choosing a return value by what Claude needs to learn

In the beta browser toolset of the Anthropic Python and TypeScript SDKs, each driver member (a method for one browser action) has a set kind of return value, and that value decides what Claude reads. Start from the information you want to deliver.

**How the page looks.** Use `screenshot` or `zoom`. The two share `BetaScreenshotResult`, and each produces one image block.

**What the page, console or network log says.** Six members return a string that is passed straight on: `read_page`, `get_page_text`, `find`, `read_console`, `read_network` and `javascript_exec`. A search with no matches can return an empty string, which Claude reads as `(empty)`.

**Where the browser landed.** `navigate` returns `BetaBrowserNavigateResult`, shown as `Navigated to {url} — {title} (HTTP {status})`. The SDK doesn't parse the URL. A username or password inside it, the path of a `file:` URL and the contents of a `data:` URL all reach Claude.

**Which tabs exist.** The tab members have return values: a tab entry for `new_tab` and `switch_tab`, a list of tab entries for `list_tabs`, nothing for `close_tab`. Claude, however, reads only the `browser_state` block, which the SDK builds from the driver's state report.

**That an action happened.** All remaining members, `left_click` among them, return nothing or one line of text. Claude reads a brief confirmation such as `Clicked.`. A returned line comes next as a separate text block, useful for a remark such as "A menu opened." The SDK doesn't hide local paths in that line.